**Checking an environment's network settings**

Which hosts does an environment allow, and are package managers or MCP servers allowed? The example reply of the Claude API's beta List Environments method (`GET /v1/environments`) shows where to look. Its sample environment allows package managers, does not allow MCP servers, and lists one host:

```json
{
  "allow_mcp_servers": false,
  "allow_package_managers": true,
  "allowed_hosts": ["api.example.com"],
  "type": "limited"
}
```

This object of type `"limited"` is named `networking`, and it is nested in the environment's `config`, which in the sample has the type `"cloud"`.